Arjun's agent for a recipe site can open pages and click into the search box, but it never enters any text. In his driver he added a method called `type`, matching the action's name as he did for `navigate` and `left_click`.

This member is the exception in the Anthropic TypeScript SDK's beta browser toolset (`browser_toolset_20260801`). The member is called `type`, but the method that implements it in a `BetaAbstractBrowserToolset20260801` subclass is `type_`, with a trailing underscore. A member that is not overridden is sent to the API as `enabled: false`, which is what happened to Arjun's typing action. Renaming the method solves it:

```ts
protected override async type_(ctx: BetaToolsetCallContext, input: Beta.BetaBrowserTypeInput) {
  await this.backend.typeText(input);
}
```

`typeText` stands for his own backend call. The input type follows the `BetaBrowser<Member>Input` pattern, and its doc comment is the member's contract.